A booking service for food trucks applies to weekend markets on its customers' behalf. Its developer enabled uploading so that Claude could attach each truck's menu, yet every attempt is refused before the browser does anything.

The cause is a missing option. In the browser toolset, a beta class in the Claude Platform Python and TypeScript SDKs, leaving out `file_policy` (`filePolicy` in TypeScript) makes the SDK refuse any upload that gives a path or a document ID.

Passing the shipped policy fixes it: `BetaLocalFilePolicy` in Python or `BetaNodeFilePolicy` in TypeScript, with the menu folder as an upload root, meaning a directory that uploads may come from. The SDK then resolves each upload path, following symlinks, and refuses whatever ends up outside the roots. A link in the menu folder that points elsewhere is refused. These checks protect only a browser sharing the SDK process's filesystem.